Yesterday on the train, Leila, an operations director, started asking her meeting assistant about vendor calls. Today she is working in Claude and wants to continue that thread, while also kicking off two other reviews without waiting for each to finish.

Fred, the Fireflies AI assistant, works in the background, and that makes all of this possible through the Fireflies connector. Claude can run several Fred sessions at once, so her two new reviews can proceed side by side. Claude can ask follow-ups in the same session. It can also pick up a session the user started in the Fred app, which covers the vendor thread from the train. Leila needs the Fred permissions kept checked when she connects, and these sessions can use her AI credits.